**Q: What is D&B Finance Analytics built on, according to its Claude marketplace listing?**

Two D&B assets underpin it. The listing says D&B Finance Analytics is anchored by the D‑U‑N‑S® Number, which it calls a "global standard," and powered by the D&B Commercial Graph™. On that foundation, the listing claims the product helps organizations reduce ambiguity, improve consistency and make more confident commercial credit decisions at scale. Those benefits, like the "global standard" label, are the listing's own claims about the product. The listing also notes that using D&B Finance Analytics with Claude requires a D&B Finance Analytics license.